An outcome, in Claude Managed Agents, is a statement of what a session's end result should look like and how its quality is measured. Once one is defined, the agent works toward that target, evaluating and revising its work until the outcome is met or the iterations run out. The feature has beta status, and that status is the same for every model. Whether a session runs on `claude-opus-5-6`, `claude-sonnet-5-6`, `claude-haiku-5-5` or another supported model, outcomes remain in beta.